**Injecting output from a script that exits 1 in a Claude Code skill**

Suppose a Claude Code skill runs a check script through dynamic context injection, and the script returns exit code 1 whenever it finds problems. Under the default `bash` shell that exit code counts as a failure, because only search and comparison commands are allowed to exit 1. The whole invocation would abort and Claude would never see the skill. To prevent this, end the command with `|| true`:

```markdown
!`./check.sh || true`
```

The same fix suits any other command for which a non-zero exit is expected.